**Site sent me a one-time login code mid-task. Where do I type it?**

Claude can show you a secure sign-in form for it. When a site in the Claude Desktop built-in browser asks for a one-time sign-in code, you type the code into that form, which is designed to keep a typed code out of your chat. Some sites require you to type the code yourself.

Before entering anything, look at the site named on the form and confirm it is the one you expect. Only enter or approve a code that you asked for. Sign-in codes aren't available in some organizations, so the form may not show up for you.